A `thinking` block never appears in a forced response from the Claude API. When `tool_choice` is of type `tool` or `any`, Claude skips thinking and the response starts with the `tool_use` block. Forced tool use does work with adaptive thinking on models that accept it, so the request goes through, but compatibility doesn't mean Claude thinks before the forced call. Claude Opus 5 is one model that accepts forced tool use. Claude Fable 5.2 and 5.1, Mythos 5.2 and 5.1, Opus 5.6 and 5.5, and Sonnet 5.6 and 5.5 reject it with a 400 error.